**Keeping custom skills when a personal Claude account joins an organization**

Migrating a personal Claude account to a Team or Enterprise organization leaves your custom skills behind. These are the skills you made or uploaded to teach Claude your own workflows, and the ones worth keeping need to be saved before you migrate. For each, open its details by clicking it in Customize > Skills. The "..." button beside the toggle then offers the command that saves a copy, "Download."